The screening is done at a library-cataloguing service: a sheet now shows which library networks qualify for the no-retention option. The developer added a `qualifies` column in the company database and wonders whether anything is left.

Two steps remain on Claude Platform, because a private column is not the mark that Anthropic asks for. After checking end customers against Anthropic's criteria for zero data retention (ZDR), the service separates eligible traffic from other traffic. It then marks the eligible end customers, which happens after user profiles are created. Every end customer that gets marked needs a user profile, so each qualifying library network needs one before it can be marked. All of these steps are due before the service offers ZDR on the models the check covers, unless Anthropic gave a later date for a specific model.